The invoice-chase skill in Anthropic's Small Business plugin pairs each customer score, a label drawn from payment history, with one email tone. A `good-payer` gets Gentle, which is friendly, assumes an oversight and opens with grace. An `occasionally-late` customer gets Neutral, a professional and factual follow-up with no judgment. A `repeat-late` customer gets Firm, which is direct and states a deadline, with no warmth and no accusation.